"Use it ten times a day and get used to it" was the AI mandate that a manufacturing VP issued in January 2025, as CEO David Humphreys recalled in an Anthropic customer story. That July, more than 200 employees dialed in to hear 16 colleagues present real use cases. The event had run five times by the interview, with agents doing real work appearing for the first time at the latest one. Three questions frame each session: the business problem, the way AI was applied, and the value. The event is the AI Summit of TAMKO Building Products.